At a regional office, a grants specialist asks Claude to search her OneDrive, and the request fails with a network error. The network engineer searches the message for a Microsoft error code starting with `AADSTS` and finds none.

The absence of a code is the clue. The Microsoft 365 connector in Claude Desktop (Claude for Government) runs locally on each member's machine and calls Microsoft Graph directly from the device. When sign-in or Claude's Microsoft 365 calls fail with a network error and no `AADSTS` code, the device cannot reach the Microsoft Entra or Microsoft Graph host for the tenant's Azure cloud.

To fix it, the engineer allows outbound HTTPS from the member's device to the Microsoft Entra and Microsoft Graph hosts that belong to the agency's Azure cloud.